A logistics analyst knows things about his shipment tables that no schema shows: one column is often blank, and another has a quirk left by an old import. The SQL that his Claude-based assistant writes ignores all of this, because the prompt holds only table and column definitions. The Claude Cookbook guide "Text to SQL with Claude" (September 23, 2024) suggests two additions that can help Claude generate better queries.

Column statistics are useful facts about each column:

- the percentage of empty values
- the lowest and highest values for number columns
- the most common values for category columns

Data quality notes mention known issues or special cases in specific columns or tables.

The analyst puts both in the prompt alongside the schema: the blank rate goes in as a statistic, and the import quirk goes in as a note on that column.